**Picking up a very old conversation**

Oren, a freelance developer, goes back to a client project after a long pause and wants to resume the Claude Code conversation where the design was worked out. That conversation began on version 2.1.285, and he remembers reading that the model's earlier thinking would be carried along.

What he remembers was a fix in Claude Code 2.1.288, which kept the model's earlier thinking when resuming a conversation started on 2.1.286 or earlier. Claude Code 2.1.318 (November 4, 2026) removed that fix. On 2.1.318 or later, that thinking can be dropped when such a conversation is resumed.

The version on which the conversation started decides whether the removal concerns it, and Oren's falls within "2.1.286 or earlier". He shouldn't count on the old thinking being there, so he restates the design reasons that matter in his first message after resuming.